**How should merge requests from Claude be reviewed in GitLab?**

A merge request opened by Claude deserves the same review as one from any other contributor to the project. The job that produced it should also be constrained: restrict what it is permitted to do and restrict its outbound network access (egress). These measures are among the security considerations for Claude Code GitLab CI/CD, which is in beta and maintained by GitLab.